The IAM permissions reference for Claude Models on Google Cloud (Anthropic managed) is located at https://platform.claude.com/docs/en/api/claude-models-on-google-cloud-anthropic-managed-iam-permissions. It is a lookup page for three related subjects: permissions, roles, and audit log types, the last given by API route. One exception applies to route coverage. Some organization-level routes, which are recorded in Admin Activity logs, aren't listed on that page. The permissions themselves are defined by the `claude.googleapis.com` service.